**Authentication for Archive Service Account**

The Archive Service Account endpoint, a beta organization endpoint of the Claude API at `POST /v1/organizations/service_accounts/{service_account_id}/archive`, has one credential requirement: an OAuth access token that carries the `org:admin` scope. A scope is the permission attached to an OAuth token, and `org:admin` is the one this endpoint demands. Admin API keys are not accepted here, so a script that holds only such a key cannot archive a service account.